**Chat in a Zoom Video SDK for Linux session**

To receive chat, implement `onChatNewMessageNotify()` in the delegate that handles SDK callbacks. To message everyone, call `sendChatToAll(text)`; to message one participant, call `sendChatToUser(user, text)`. Only the host can remove a message, using `deleteChatMessage(messageID)`, and `getChatPrivilege()` returns a `ZoomVideoSDKChatPrivilegeType` for checking privileges. As described in the partner-built Zoom plugin's singleton-hierarchy guide in anthropics/knowledge-work-plugins, these methods belong to the Chat Helper, `IZoomVideoSDKChatHelper`, reached with `getChatHelper()`.

```cpp
IZoomVideoSDKChatHelper* chat = video_sdk_obj->getChatHelper();
ZoomVideoSDKChatPrivilegeType priv = chat->getChatPrivilege();
chat->sendChatToAll("Hello everyone!");
```